A podcast producer paid one editor USD 900 and a musician USD 550 for their services, and he is unsure which of them needs a year-end tax form. The 1099 prep package from the tax-season-organizer skill, part of Anthropic's Small Business plugin, sorts them by amount.

The skill counts a contractor as requiring a 1099-NEC form when paid USD 600 or more for services, which covers the editor. Payees paid USD 400 to USD 599, like the musician, go in a near-threshold table flagged for accountant review, with a note to verify that no additional payments were missed.

The package's summary gives four counts: total contractors paid, the number needing a 1099-NEC, the number missing a W-9 form (with the January 31 filing deadline noted), and the number near the threshold. The header reads "Not tax advice."